`evals.json` is the file in which skill-creator, a plugin in Anthropic's anthropics/claude-plugins-official repository, defines the evals for a skill. It lives at `evals/evals.json` within the skill directory. The file has two top-level fields: `skill_name`, which matches the name in the skill's frontmatter, and `evals`, an array holding the individual evals.

```json
{
  "skill_name": "example-skill",
  "evals": [
    {
      "id": 1,
      "prompt": "User's example prompt",
      "expected_output": "Description of expected result",
      "files": ["evals/files/sample1.pdf"],
      "expectations": [
        "The output includes X",
        "The skill used script Y"
      ]
    }
  ]
}
```